**Worked example: merging two rankings with reciprocal rank fusion**

A RAG pipeline that runs both semantic search (vector embeddings) and lexical search (BM25) ends up with two result lists. Concatenating them is not enough, since the two methods use different scoring systems. The Claude Academy course Building with the Claude API merges them with reciprocal rank fusion (RRF), which normalizes the rankings and combines them fairly.

The formula is:

```
RRF_score(d) = Σ(1 / (k + rank_i(d)))
```

Here `d` is a document or text chunk, `rank_i(d)` is its rank in the i-th ranking, and `k` is a constant. A higher score marks a more relevant chunk. In practice `k` is often 60, but this example sets it to 1 so that the results are clearer.

Take a search for "INC-2023-Q4-011" over a document split into numbered chunks. The course's `VectorIndex` class returns Section 2, Section 7 and Section 6, in that order. Its `BM25Index` class returns Section 6, Section 2 and Section 7.

| Chunk | Vector rank | BM25 rank | Calculation | RRF score |
|---|---|---|---|---|
| Section 2 | 1 | 2 | 1/(1+1) + 1/(1+2) | 0.833 |
| Section 7 | 2 | 3 | 1/(1+2) + 1/(1+3) | 0.583 |
| Section 6 | 3 | 1 | 1/(1+3) + 1/(1+1) | 0.75 |

Sorting from highest to lowest gives Section 2 at 0.833, Section 6 at 0.75 and Section 7 at 0.583. Section 2 wins because it placed well in both indexes. Section 6 topped the BM25 list, but its third place in vector search leaves it second overall.